**Five mistaken assumptions about Compliance API errors**

*"A 400 proves that my parameters are wrong."* In the Claude Compliance API, a 400 Bad Request normally means a rejected parameter or header, or an API that is not enabled. The "transcript page too large" 400 breaks the pattern. The local session messages endpoint can return it for a page of a very large session with every parameter valid. Local sessions run on users' machines, while remote sessions run in the cloud.

*"401 and 403 are the same key problem."* A 401 Unauthorized says the key is unrecognized, deactivated or expired, so re-enable it or replace it. A 403 Forbidden calls for creating a key with the missing scope or using the right key type. On a project or file delete, a 403 can also be a delete refused by organization settings.

*"A 404 always means the resource is gone."* When the message names a resource, it was usually deleted or never existed, and it should leave the queue. Some 404s mean something else. A 409 Conflict is a different matter: the request clashes with the resource's current state, and the retry comes only after the conflict is resolved, for instance by detaching child resources.

*"With the API off, nothing ever works."* Every endpoint returns "Compliance API is not enabled for this organization", with one exception. A linked Claude Console organization with Enterprise Frontier Safeguards keeps a specific set of endpoints working while its parent organization's Compliance API is off.

*"Message text is safe to match in code."* It is stable enough to copy into a runbook but might be reworded. Code should match on the status code and `error.type`.